Within 30 days was the period in which admins could opt in to migrate, according to Anthropic's announcement of June 23, 2026. The migration concerned the existing Claude in Slack app, which was being replaced by a new product that brings Claude into Slack channels as a teammate. The replacement, in beta for Team and Enterprise customers at that date, is Claude Tag.